**I finally wrote a prompt that works perfectly in Claude in Chrome, and I keep pasting it in from a notes file. Is there something built in for reusing it?**

Save it as a shortcut. In the Claude in Chrome extension, a shortcut is a saved prompt you can reuse instantly:

1. After crafting a prompt that works well, save it as a shortcut.
2. Type "/" in the chat to see your saved shortcuts.
3. Select one to apply the same instructions immediately.

When you want to change or remove a shortcut, edit or delete it through the extension settings. Shortcuts can also be scheduled to automate recurring tasks, using the clock icon in the upper right corner of the extension panel.